A student unpacks a project archive from a classmate and runs a Claude Code skill that gathers live information through shell commands, known as injecting dynamic context. The skill's command is refused with one of these messages:

```
Couldn't run `<command>` for <name>. This folder or one above it looks like a bare git repository that may not be yours
Couldn't run `<command>` for <name>. A file named HEAD or .git in this folder or one above it may not be yours
```

Both come from Claude Code's permission checks on injected commands. The check covers the current folder and the ones above it. The student therefore inspects the parent directories too, looking for a bare git repository layout or a file named HEAD or .git that she didn't create.